**Group owners in Claude Enterprise**

A group owner is a person in a department who reviews usage and fields questions from their team on Claude Enterprise. The job does not require the Owner or Admin role. An admin can create a custom role with the Analytics (Can view) permission, optionally adding Billing (Can view) for the Usage page, and assign it to a small usage reviewers group. These admin permissions apply only to members whose role is set to Custom. Analytics view access is organization-wide, not limited to the owner's group; for a team-only view, group owners can be allowed to run smart reports scoped to their groups.